A garden center subsidiary copies its Claude activity into an internal usage dashboard. Its loop stops as soon as a page comes back shorter than requested, and it authenticates with a Compliance API key restricted to one organization.

A change announced on December 8, 2026 affects both the data and the loop. Keys restricted to one organization began to read more of the Compliance API Activity Feed: sign-ins, sign-outs, and changes to the parent organization's security settings. The change reached parent organizations gradually, so the new activities may not have appeared on that date. Keys for the parent organization returned the same activities as before.

A short page does not signal the end of the feed, since a page can hold fewer than `limit` activities. The developer should change the loop to keep paging until `has_more` is `false`.